**`sensitivityLabels` doesn't cover other routes to Claude**

`sensitivityLabels` belongs to the local Microsoft 365 connector in Claude Desktop, and it lists the Microsoft Purview labels whose files and email that connector blocks. Content can also come to Claude by routes that the list doesn't cover: files that users upload, folders on the device, and other connectors. A listed label on content arriving in one of those ways doesn't cause this list to block it.